**Decision Guide: Does This Claude Cowork Task Call for Computer Use?**

Computer use is Claude's ability to click, type, and navigate apps on your screen. It is in beta for Pro, Max, and Ultra plans in the Claude Desktop app on macOS and Windows. Four questions sort most Cowork tasks.

**Is there a connector for the tool?** A connector is a direct integration, such as those for Gmail, Google Drive, Microsoft 365, or Slack. Claude uses one whenever it is available, since no path is faster or more reliable. Slack messages arrive in seconds through a connection, while clicking through Slack on screen is much slower and more prone to error.

**Can a browser do the job?** The browser is second in Claude's order of tools. Claude may use the one built into the Claude Desktop app, or your own Chrome through Claude in Chrome if you prefer that browser.

**Does the work live in apps or files on your machine?** Screen interaction, the third and last option, fits here. Suitable tasks include:
- compiling local files and connected tools into a formatted competitive analysis
- opening a phone simulator, interacting with the app you developed, and finding UX issues
- navigating an internal dashboard or specialized team tool that has no connector

**Is the app or information sensitive?** If so, keep computer use out of it. Anthropic recommends against granting access to banking, healthcare, or government apps. It strongly advises against using computer use to manage financial accounts or investments, handle legal documents or contracts, process medical or health information, or interact with apps that hold other people's personal information.